Claude Mythos Preview and the Claude 4.7 and later models share a trait that affects token counting: they use a newer tokenizer, which determines how many tokens a given text produces. Identical input text comes out to approximately 30 percent more tokens than on earlier models. The precise increase varies with the content and the workload shape. Counts measured against earlier models should not be reused; prompts should be counted again with `messages/count_tokens` against the model that will actually serve them.